Financial services and many other fields depend on slide decks for critical information, and those decks mix written text with charts and graphs. Reviewing them well calls for a method that reads the words and also sees the visuals. Claude covers both when it is given the deck as a PDF: it draws on extracted text and on vision while processing the document. This Claude API capability is named PDF support, and a Claude Cookbook recipe published March 3, 2024 demonstrates it with the model `claude-sonnet-5-5`.